The PostHog connector for Claude includes two query tools in the tool list on its Claude marketplace page. One is `query-run`, and the other is `query-generate-hogql-from-question`. HogQL, which appears in the second name, is one of the two ways the listing says users can query analytics, with natural language being the other.